A product designer's brand setup has come over from standalone Claude Design (claude.ai/design) into Claude, but he can't yet preview its sections or edit them on the page. He wonders whether the move went wrong.

Every migrated design system has one step left, and it belongs to the design system's owner. If that's him, he does this:

1. Open the design system.
2. Select **Finish the migration** and send the request to Claude.
3. If a message says the request was copied, paste it into a conversation with Claude and send it.

Claude then reorganizes the files so that each section can be previewed and edited on the page. Until that's done, he can still get changes made by asking Claude. A design system holds a company's design decisions in reusable form; the feature is in beta on Pro, Max, Ultra, Team and Enterprise plans.